**I believed `ant apply` looks up existing agents by name, so a lockfile commit that branch rules reject would sort itself out next run. Wrong?**

Wrong, because `ant apply` manages only what `claude-lock.json` lists. If a CI run's lockfile never reaches the default branch, the next run goes one of two ways. It creates the new Claude API resources a second time, scheduled deployments included. Or, if the earlier run also updated a resource, it refuses to apply.

On GitHub this occurs when your rules block direct pushes to the default branch. The fix has two parts: add a GitHub App to the ruleset's bypass list, and set `token` in the workflow's `actions/checkout` step to that app's installation token. The workflow can then push the lockfile.